A group presenting a paper needs both something to show and something to say, with the speaking split sensibly among its members. Claude can supply both in Claude.ai: a DOCX speaking script that spreads the material logically over the presenters and opens in Word for personal edits, and a Canva deck structured by the themes emerging from the data, delivered in three design options. This pair of deliverables is the sample result in Claude Academy's use case "Turn research into presentations."